**Questions about past growth, future drivers and the price target in an initiating-coverage report**

*Which document do these answers describe?*
They describe the Word report assembled in Task 5 of the initiating-coverage skill, from the equity-research plugin in Anthropic's financial-services repository.

*How is Claude told to explain past growth?*
It writes a Historical Performance analysis of 1,200-1,800 words. The data comes from two tabs of the Task 2 financial model, Income Statement and Revenue Model, and Claude calculates key metrics from them, for example revenue CAGR (compound annual growth rate) from 2020 to 2024. Specific numbers come first: revenue at the start of the period, revenue at the end and the CAGR. The explanation of what drove the growth follows.

*Where does the report discuss future growth?*
A Key Growth Drivers section of 800-1,200 words covers between three and five drivers. The instructions ask for specific quantified opportunities, for timelines and milestones, and for references to specific data in the financial model.

*Does Claude write the valuation section's Price Target and Recommendation text from scratch?*
No. Historical Performance and Key Growth Drivers are new writing in Phase C, but in Phase D Claude extracts the Price Target section from Task 3's markdown file and converts it to Word paragraphs.

*What should that text contain?*
It should give the final recommendation (BUY/HOLD/SELL), the price target with percentage upside, the key catalysts and the key risks.

*Is the result investment advice?*
The repository's README says that nothing in it constitutes investment advice, that the agents draft analyst work product for review by a qualified professional, and that every output is staged for human sign-off.